Dmitri, a game developer, keeps the location of his last export folder in a text file. He asks Claude Code to delete that folder, and this command gets flagged:

```bash
rm -rf "$(cat last-export.txt)"
```

When a recursive `rm` has a target made only of command substitution output, Claude Code can't check the target before the command runs. It treats the target as a critical path, one of the locations it protects from `rm` and `rmdir`, like the home or working directory.

The fix takes two steps. Run the substitution on its own first, then remove the literal paths it prints:

```bash
cat last-export.txt
rm -rf /home/dmitri/game/exports/old
```

The prompt tells Claude to do the same. Setting `CLAUDE_CODE_DISABLE_SUBSTITUTION_RM_PROMPT=1` in the environment that launches Claude Code turns this check off.